The `data-consolidate` skill in Claude for Manufacturing proposes no automatic fix for Class 1 orphan records, which are records pointing to a key that is absent from the other dataset. It treats an orphan as "a question, not a formatting problem." The skill reports the orphans with their quantities and dates and states which of three explanations the surrounding evidence supports: an unauthorized job, a work order deleted after the fact, or exports from different dates. It checks the date window before concluding anything.